# Renewals and Rising Prices in the saas-msa-review Skill

Anthropic's claude-for-legal repository includes a commercial-legal plugin for in-house contract work. One of its skills, saas-msa-review, guides Claude through software-as-a-service (SaaS) subscription agreements. On top of the standard playbook check, it adds an overlay of six categories: auto-renewal mechanics, price escalation, data portability and exit, uptime and SLA, subprocessors, and service changes and deprecation. In every category Claude is told to list what the contract says and compare it with the team's position recorded in `~/.claude/plugins/config/claude-for-legal/commercial-legal/CLAUDE.md`. Hardcoded thresholds are not to be applied.

Auto-renewal comes first. According to the skill, the single most common way a SaaS deal goes wrong is that nobody notices the renewal notice window, leaving the customer locked in for another year at a higher price. Four elements are examined: the length of the renewal term (same as the initial term, longer, or a multi-year auto-convert), the number of days before renewal in which notice to cancel must be given, the notice method (email, written notice to legal, portal-only, or certified mail), and the price on renewal (same, CPI-capped, then-current list, or uncapped discretionary). Whether or not anything is flagged, Claude is to extract and record the exact renewal date and the notice window, since those feed the renewal-tracker skill.

Price escalation is the second category, with three elements. The annual escalator might be a fixed percentage, CPI, or uncapped. Usage overage might be priced by a published rate card, at a premium rate, or left unspecified. The word "fees" might cover the subscription only, or stretch to broadly defined "additional services."